Developers who have a content policy written as a document, and who want software to enforce it as rules, can find a worked method in Anthropic's claude-cookbooks repository on GitHub. No code has to be run to study the results, because the starting notebook, `guide.ipynb`, already contains its executed outputs. The material sits under `capabilities/content_moderation/` and is titled "Content policy enforcement with Claude".